A support lead is writing setup notes for a team with mixed laptops. The team's Claude Code plugin catalog lives in a private repository reached by an `https://` address, and he needs to say which password-storage setups let plugins refresh without anyone watching.

The refresh is background auto-update, which Claude Code runs after a session starts once a user or admin has enabled it. For a private marketplace on an HTTPS remote, its check is authenticated by a git credential helper, the tool git asks for logins, provided the helper can supply a stored credential without prompting. Three helpers work this way:

- Git Credential Manager
- the macOS Keychain helper
- `git-credential-store`

Each of them works only once it holds a credential for the host. His notes should therefore tell teammates to sign in to the helper first.